**Q: In the Zoom Meeting SDK, `onRecordingStatus` tells me about both local and cloud recordings, right?**

Only local ones. On `IMeetingRecordingCtrlEvent`, the recording event interface, `onRecordingStatus(RecordingStatus status)` reports local recording status changes. Cloud recording changes arrive through a separate callback, `onCloudRecordingStatus(RecordingStatus status)`, which takes the same parameter type.

The Windows example in the Zoom plugin for Claude handles these `RecordingStatus` values in `onRecordingStatus`: `Recording_Start`, `Recording_Stop`, `Recording_Pause`, `Recording_Connecting` and `Recording_DiskFull`. The last means that recording stopped because the disk is full, and the example's switch statement sends it to the error stream:

```cpp
case Recording_DiskFull:
    std::cerr << "Recording stopped - disk full!" << std::endl;
    break;
```

A `default` branch prints any other status value.